**Sample incident review: batch results stranded in an archived workspace**

This illustrative review concerns a platform on Claude Platform that was deleting the user profile of a departing Enterprise Frontier Safeguards (EFS) customer. The profile had one linked workspace with the customer's bucket attached.

*What happened.* An engineer sent the delete request, and the API refused it, as it does until every workspace linked to the user profile is archived. The engineer archived the workspace right away and retried. The API refused again, because a bucket had been attached and the delete is blocked for 3 hours after archiving detaches it. Meanwhile, the customer asked for their last message batch results.

*Impact.*

- The results and files still existed, since archiving doesn't delete them, but nobody could download or delete them anymore. Archiving can't be undone.
- One Safety Case was still awaiting the customer's response. With the bucket detached, Anthropic might not read that response.
- Live traffic had been left for archiving to halt. Archiving does stop requests, though not always at once.

*Cause.* The engineer treated each API refusal as the next instruction and so skipped the two steps that belong before archiving.

*Corrected sequence.*

1. Stop every request that carries the user profile ID, have the customer respond to open Safety Cases, and wait until they close.
2. Download the needed files and results, and delete those that must be erased.
3. Archive each linked workspace.
4. Wait 3 hours if a bucket was attached.
5. Send the delete request.